"Does the AI in our development platform only write code, or can it help my people too?" asks a project manager whose team includes planners and security reviewers as well as programmers. Her company uses GitLab, a platform for software development, deployment and security. According to Anthropic's customer story, GitLab has integrated AI throughout its platform, with features for generative coding, interactive chat, planning summarization, and explaining and remediating software vulnerabilities. The list reaches beyond programming: planning material can be summarized, and security weaknesses can be explained and fixed. The story says that GitLab hit its stride when more advanced AI models became available, and that it chose Anthropic's Claude 3 models to power its AI-powered Duo features.